**How far back does the news in an `earnings-preview-single` report go, and how does it differ from the themes list?**

The news covers the last 60 days. On page 2 of the report from S&P Global's `earnings-preview-single` skill, "Recent News & Developments" has 3-5 bullets of one line each, giving the date, the headline and a brief impact assessment. Only material items that could affect the upcoming print (the earnings release) or guidance belong there. "Themes to Watch" looks forward instead. It also has 3-5 bullets, each 1-2 sentences at most, on what management needs to deliver, what could surprise, and what the bears are focused on.